**What is `computer_toolset_20260801`? I expected computer use to be a single tool.**

`computer_toolset_20260801` is a toolset version of Claude's computer use tool on the Claude API. The word "toolset" matters, because working with it involves four things: configs, member tools (the tools that belong to the toolset), batch actions, and a `toolset_name` on results. Configs are part of the setup, and `toolset_name` concerns the code that handles results, so learn both sides before you write your integration. Anthropic's Computer Use documentation page on platform.claude.com describes each of these pieces and has a section on API support, which is worth checking before you commit to this version.